**Q: How should I word the request that gets Claude to pick a category for the user's input? An example would help.**

In a routing workflow, where Claude classifies input so your app can choose a specialized prompt, that request is the categorization prompt. You send it to Claude as a user message, and it can wrap both the input and the options in XML tags. Here is one for a video script tool:

```
Categorize the topic of a video into one of the listed categories:
<topic>Python functions</topic>

<categories>
- Educational
- Entertainment
- Comedy
- Personal vlog
- Reviews
- Storytelling
</categories>
```

The `<topic>` tags hold what the user entered, and the `<categories>` tags hold your predefined genres. Claude's reply names the category.